Dropping a topic because it rarely appeared on past exams is how students get burned, so a forecast should change how study time is weighted without removing anything on the syllabus from review. A forecast built on old exams also misses this year's developments, such as a new case the professor stressed in class lectures, unless the student mentions them. Both cautions are stated by `exam-forecast`, a skill in the law-student plugin of Anthropic's claude-for-legal GitHub repository.